**Q: Surely "approved" means we can accept the Enterprise Frontier Safeguards terms? I'm writing an internal runbook and had it as a single step.**

Give it three branches. After Anthropic approves an Enterprise Frontier Safeguards (EFS, in beta) application, the Verification Portal page can show any of these:

| Page shows | Meaning | Next step for EFS |
| --- | --- | --- |
| **Approved**, with **Finish setup** | Setup can proceed | Finish setup |
| **You're approved**, with **Set up organizations** | The terms aren't open to your company | **Contact support** |
| **Setup isn't open for this organization yet** | This organization can't accept the terms | **Contact support** |

Only the first branch leads directly to accepting the terms.